A freelance developer starts the summarization evaluation from Anthropic's claude-cookbooks repository and is stopped by the message "python: command not found", even though `python3.11` is installed on his machine. The cause is a default in Promptfoo, the tool that runs the evaluation: it runs `python` in the user's shell, and the error appears if no python binary is present.

He should make sure `python` points to the appropriate executable, or override the binary with the `PROMPTFOO_PYTHON` environment variable. The variable accepts a path:

```
export PROMPTFOO_PYTHON=/path/to/python3.11
```

It also accepts just the name of an executable in his PATH:

```
export PROMPTFOO_PYTHON=python3.11
```